**The output token count is much higher than the text I got back. Can I see how much went to Claude's reasoning, and should I compute cost from that breakdown?**

The breakdown is in `usage.output_tokens_details` in the beta Messages API (`POST /v1/messages`) response. This object, which can be null, splits output tokens by category. It can show, for example, how many of the billed output tokens were spent on internal reasoning that may have been summarized before it reached you.

Use it for observability only, as it is a read-only decomposition. For billing, rely on `usage.output_tokens`, which is the inclusive and authoritative total. Token counts in `usage` also don't match the visible content one-to-one; `output_tokens` is non-zero even for an empty string response.